The owner of a print shop is tired of explaining every month what her month-end report should contain. Step 3 of the close-month skill in Anthropic's small-business plugin addresses that. It runs the report-builder skill to package and deliver the close, taking as inputs the P&L (profit and loss) narrative and packet from Step 1 and the 30/60/90-day cash forecast from Step 2. The output is one merged close packet, delivered as a chat summary first and then the workbook. The skill also tells Claude to save the report definition, so that next month's close publishes the same pack without being described again. Once the print shop's pack is set up, the following month's close uses the same saved definition.